# Release checklist: a stock assistant that streams its reasoning

Use these checks before shipping a chat assistant on the Claude API that has thinking enabled, streams its responses, and calls tools. Thinking is Claude's reasoning before an answer, returned in thinking blocks. The checks assume a supported model such as `claude-opus-5-6`.

## Display

1. **Order on screen.** Thinking text renders first, as it arrives, and the answer renders after it. Anthropic's example "Streaming thinking summaries" follows this sequence and is a good reference for the interface.
2. **Wording of the label.** The panel is titled as a summary. The streamed text is a condensed account written by a different model from Claude's full thinking, so a caption such as "raw thoughts" is inaccurate. No `display` value returns the raw thinking.
3. **Turns with nothing to show.** The layout survives a reply that has no thinking. Adaptive thinking lets Claude determine per request whether to think, and `"omitted"` sends no thinking text ahead of a streamed answer.
4. **Cost estimates.** The budget counts the full thinking, which is billed with any `display` value.

## Agent behavior

5. **Reference build.** Someone on the team has worked through "Build an agent that thinks across tool calls", Anthropic's example in which you construct a small inventory agent that pairs tool use with thinking.
6. **Continuity between turns.** A follow-up message can build on earlier reasoning. The inventory agent in that example retains its reasoning as the conversation moves from turn to turn, which is the behavior to compare against.
7. **Blocks sent back.** Thinking blocks return to the API during every tool loop, where this is required. They also return in other turns, where it is recommended because the models that keep earlier blocks use that reasoning.